`guest_policy` edits in the Claude Tag API (beta, Claude Enterprise organizations only) can end sessions, and the level being edited matters. The setting controls what Claude does while a Slack guest is in a channel. Changing it on a channel can end that channel's running sessions, including when Set Up Slack Channel makes the change; they end in the background, and the response doesn't wait. Changing it on a workspace ends nothing immediately, but a session in a channel that inherits the policy can end when its next message arrives.